A board game café's rules helper answers questions from long rulebooks held in the Claude API's prompt cache. Heavy questioning about already cached games causes no trouble, but loading dozens of new rulebooks at once brings 429 errors for growing too quickly.

The difference lies in what a ramp limit counts. A ramp limit caps how fast an organization's token usage on a model can rise, and it treats input the same way as the cache-aware input tokens per minute (ITPM) limit:

- `input_tokens`, the uncached tokens after the last cache breakpoint, count.
- `cache_creation_input_tokens`, the tokens written to the cache, count.
- `cache_read_input_tokens`, the tokens read from the cache, don't count.

Writing many rulebooks to the cache together is a sharp rise in counted tokens, while rereading them adds nothing. The developer can add the new rulebooks a few at a time.